**Legacy code, onboarding, incidents and non-technical contributors**

Modernizing a legacy codebase, getting new engineers onboarded faster, automating the response to incidents, and letting non-technical people contribute are four different jobs. All four appear as examples of what agentic coding tools can do in Chapter 02 of Anthropic's guide to scaling agentic coding. Those tools are AI systems that work as autonomous coding agents, and according to the guide the four examples only scratch the surface of what is possible.